Why does a two-line horoscope-style blurb for a stargazing app take so long to arrive? The developer, who generates the blurbs with the Claude API and thinking turned on, has already cut the visible text to the bone and expected the wait to shrink in step with it.

The visible text is only part of what Claude writes. Output tokens are produced one after another, and thinking tokens, the reasoning Claude does apart from its reply, count as output too. Each token left unwritten comes off the time to finish, whether it would have been reply text or thinking.

So the developer looks at total output. A specified output shape trims the reply. A lower effort level, the setting for how many tokens Claude spends on thinking, text and tool calls, trades some capability for fewer tokens. Either change is validated on the app's eval.